Follow-up prompts let a person keep developing an interactive app after Claude has built the first version. They are sent in the same conversation and serve to refine, expand or explore the app further. With a bucket list builder, for example, the person can ask Claude to adjust the styling, add more experiences to browse, or change how the categories work.